For a follow-up reply in Slack to reach the right Claude Managed Agents session, a bot has to remember which session belongs to which thread. The Claude Cookbook's Python data analyst bot leaves each session open and records its ID under the thread's `thread_ts` in a dictionary declared as `thread_sessions: dict[str, str] = {}`. That dictionary lives only in memory. A production version should store the mapping persistently, and it should archive the session of any thread that has gone stale.